Priya maintains the build tooling for a small game studio. She tries to install a shared plugin in Claude Code, and the install stops with a short line that gives her no reason: `Couldn't finish the checkout. Run with --debug.` Running the install again only repeats the message.

Claude Code can write the cause to a debug log, which she gets by launching a session with the `--debug-file` flag and a path of her choice:

```
claude --debug-file <path>
```

Inside that session she opens `/plugin` and repeats the same install that failed. Afterwards she opens the file at the path that she passed and reads it to find out why the checkout could not finish.

The same three steps apply when the message appears for a marketplace instead of a single plugin, and when it appears during an update instead of a first install.